Halfway through drafting an explanation of a legacy billing system, Mei considers having Claude Code capture the session as a web page. The draft is rough and some diagrams in her head are not settled yet. She asks a teammate who would be able to see the page the moment it exists.

By default, only she would. Every Claude Code artifact is private to its author by default, according to Anthropic's announcement of June 18, 2026. An artifact is the live, interactive web page that Claude Code builds from a session's full context, and although artifacts are shareable, each one starts out private. Beyond that default, admins manage access with an organization toggle and role-based scoping. At the time of the announcement, artifacts were in beta for Team and Enterprise organizations.